Keepers at a zoo want an agent that reads feeding schedules from an in-house server. Their developer opens the Claude Console to start a session and looks for a place to add the private link that the team deployed last week.

That link is an MCP tunnel, a Claude Platform research preview connecting a workspace to private Model Context Protocol (MCP) servers. To add it in Claude Managed Agents:

1. Go to the Sessions page (`platform.claude.com/sessions`), create a session, and select **Create new agent**. This choice is what lets the developer edit the MCP server list.
2. Under **MCP servers**, click **MCP server** and open the dropdown menu.

Tunnels appear at the top of that dropdown, above the public connector catalog. The ones shown are in the session's workspace and have at least one active certificate, so those are the two things to check if the tunnel is missing.